**Q: Zoom Plugin for Claude: which connector for recordings and meeting summaries, and what URL?**

Use `zoom-mcp`. Its endpoint is:

```
https://mcp-us.zoom.us/mcp/zoom/streamable
```

This connector is the main Zoom MCP server among the three bundled with the partner-built Zoom Plugin in Anthropic's `knowledge-work-plugins` repository. A connector here is an MCP server that gives Claude live tool access. `zoom-mcp` serves Zoom-hosted MCP workflows for meetings, recordings, summaries, and meeting assets. Its bearer token goes in the `ZOOM_MCP_ACCESS_TOKEN` environment variable. Zoom Docs and Whiteboard work are handled by the other two connectors, `zoom-docs-mcp` and `zoom-whiteboard-mcp`.